`param.Override[T](any)` is the general-purpose option in the Anthropic Go SDK for sending a custom value where a request expects a struct. In the line below, `FooParams` is a placeholder type and a number goes out instead of an object. Restoring parameters from raw JSON is a narrower task, and there `param.SetJSON` (v1.20.0 or later) is preferred: it needs no spelled-out type parameter and makes the round-trip intent explicit.

```go
custom := param.Override[anthropic.FooParams](12)
```